# Version reference: context usage features in the TypeScript Agent SDK

Several context reporting features in the TypeScript Agent SDK (`@anthropic-ai/claude-agent-sdk`) have a minimum SDK version. This list runs from the oldest requirement to the newest.

**v0.3.232: `context_usage`.** An application can send `/context` as a prompt without calling `getContextUsage()`. Claude Code then puts an `SDKContextUsage` payload in the `context_usage` field of the assistant message that carries the result.

**v0.3.257: `detail`.** `getContextUsage()` accepts this optional argument to choose how each category is counted. Its values are `'full'`, the default, and `'summary'`.

**v0.3.268: `kind`.** Each row of `categories`, the per-category token totals, is marked `"used"`, `"free"`, `"buffer"` or `"deferred"`. Code should group rows on this field rather than on the display `name`.

**v0.3.304: identifiers and origins.** `SDKControlGetContextUsageResponse`, the method's return type, has four fields with this requirement: `categories[].id`, `mcpInstructions`, and the `pluginId` and `path` fields on `agents` and `skills.skillFrontmatter` entries. `mcpInstructions` is an array of `{ serverName, tokens }` entries for the usage notes that connected MCP servers supply.

The optional `id` has thirteen listed values:

- `system_prompt`, `system_tools` and `system_tools_deferred`
- `mcp_tools`, `mcp_instructions` and `mcp_tools_deferred`
- `custom_agents`, `memory_files`, `skills` and `messages`
- `autocompact_buffer`, `compact_buffer` and `free_space`

Because a later Claude Code version can send a value outside the installed types, an unrecognized `id` should be handled as if it were absent.

```typescript
// q is the Query object that query() returned; needs v0.3.304 or later
const usage = await q.getContextUsage();
const row = usage.categories.find((c) => c.id === "mcp_instructions");
console.log(row?.tokens, usage.mcpInstructions);
```